"v4 has the best recall, but v3's prompt tightening traded a little recall for precision and nets the higher overall score" is the kind of statement an eval hill-climb on a Claude app should produce: it picks a winner and ties the result to specific changes. Writing it requires reading the rationale in every round's `vN/change.md` and the aggregate in every `vN/summary.json`. The model condenses these into a single brief paragraph, a running executive summary of all harness changes to date, which is saved as `narrative.md`.